**Lab notebook: an afternoon on our connector's claude.ai test page**

Feature: sign-up from your connector (Signing in with Claude, beta), where Claude's dialog box offers **Continue with Claude** to people adding a connector. I'm testing now because the dialog box can't be limited to testers after Anthropic turns it on. Nothing done on the test page starts a review.

**13:05.** Chose a Pro account that can add connectors. Free, Max or Ultra would also do; Team or Enterprise might block the test or add the connector organization-wide. Confirmed that its email has no account in our product and that the browser is logged out of it.

**13:20.** The OAuth app's **Who can link** setting reads **Test users only**, so three jobs came before deploying. Added the email to **Test users**. Put the Claude sign-in button behind a cookie check, since otherwise everyone visiting our login page would see a button that fails. Verified that the login page recognizes this browser as a tester's.

**13:50.** Deployed, opened the test page, clicked **Connect**, then **Continue with Claude**. The pages matched those on our test server, as expected.

**14:05.** Logged out of our product. **Test again** brought the dialog box back, which it does on every click. **Continue with Claude** led to the same account.

**14:15.** Logged out once more, clicked **Test again**, and picked **Use a different login**. Our login page appeared. Clicking our Claude sign-in button and completing the connection reached that account a third time.

**14:30.** Cleanup: removed the connector from Claude, deleted the account that the test created in our product, and logged out.